On Monday, Oren rolled out a list of approved tool-server URLs for his game studio's Claude Code sessions. By Tuesday, developers were reporting that Claude could no longer reach GitHub or Linear.

The studio runs a Claude Code self-hosted environment, in public beta on Team and Enterprise plans, where cloud sessions execute on runners inside its network. Oren's list is the `allowedMcpServers` policy setting. Claude Code applies it to the claude.ai connectors that Anthropic delivers as well as to host-seeded and user-added MCP servers, so an allowlist written for other servers blocks those connectors.

To keep the connectors available alongside a URL-based allowlist, Oren adds entries that match the Anthropic proxy paths for delivered connectors:

```text
https://api.anthropic.com/v2/ccr-sessions/*
https://api.anthropic.com/v1/code/sessions/*
https://api.anthropic.com/v1/code/mcp/*
```

The connector traffic still travels through `api.anthropic.com`, because Anthropic calls connectors from its own infrastructure rather than from the runner.